Three factors determine how quickly bulk requests submitted to Claude are processed: how big the batch is, how much demand there is at the time, and how many requests the developer is sending. Many batches are done well before the 24-hour upper bound, but some may reach it unfinished and expire. This is the processing time behavior of the Message Batches API.